While drafting a briefing for a county's IT director, a procurement analyst needed one accurate line on how the vendor itself ranked the security model under consideration. He wanted wording that he could attribute and date.

Anthropic supplied that wording in its November 30, 2026 announcement that Claude Mythos 5.2 was available in AWS GovCloud (US). There the company called Claude Mythos 5.2 "our most advanced cybersecurity model." The phrase is Anthropic's own description, comparing the model with Anthropic's other models as of that date, so the analyst recorded it as the company's claim. He added the context that came with it: the model was offered through Amazon Bedrock to eligible, verified U.S. public sector security teams for finding and fixing vulnerabilities, after an application through Anthropic's Cyber Verification Program.